**How to name and find your Claude Code sessions**

The steps below rely on features that arrived in Claude Code 2.1.69 (March 5, 2026) and 2.1.70 (March 6, 2026).

1. **Title a Remote Control session when you start it.** Version 2.1.69 added an optional name argument that sets a custom session title, visible in claude.ai/code. Inside a session, type:

```
/remote-control My Project
```

From the shell, use the flag form:

```
claude remote-control --name "My Project"
```

2. **Rename without waiting.** Version 2.1.70 made `/rename` work while Claude is processing. Earlier, the command was silently queued.

3. **Look for your latest prompt in `/resume`.** The picker was changed in 2.1.69 to show a session's most recent prompt instead of its first one, which also resolved some titles appearing as `(session)`.

4. **Browse sessions in VS Code.** Version 2.1.70 added a spark icon to the activity bar that lists all Claude Code sessions, and they open as full editors. The same update gave plans a full markdown document view that takes comments as feedback, and added a native dialog, opened with `/mcp` in the chat panel, for enabling, disabling and reconnecting MCP servers and managing their OAuth authentication without the terminal.

Two other changes may be noticeable when you return to your work. Version 2.1.69 automatically migrated Sonnet 4.5 users on Pro, Max and Team Premium to Sonnet 4.6. Version 2.1.70 changed compaction, which summarizes a conversation, to preserve images in the summarizer request, allowing prompt cache reuse for faster and cheaper compaction.